**A conversation between two maintainers of an open-source Claude API wrapper**

*Newer maintainer:* I'd like the wrapper to tidy requests. It would collect any `role: "system"` messages into the top-level `system` parameter.

*Senior maintainer:* Leave them in place. On models with preserved thinking, Claude Sonnet 5.5 for one, there's a prefix check: a change to the system prompt, tools or earlier messages can invalidate the thinking after it, and the request can get a 400 error. Moving a system message into `system` invalidates the thinking the conversation already has.

*Newer:* Users could work around that, surely.

*Senior:* They might not be able to. These are other people's requests. Whatever we rewrite changes their history, and they may have no way to see the change or fix it.

*Newer:* Then we catch the 400 and repair the request quietly.

*Senior:* Don't hide that error. Recovering for the caller is allowed, but we have to tell them we did it, because their history still contains the change.

*Newer:* What about our helper that summarizes old turns to save space?

*Senior:* Once it summarizes or cuts, the thinking in the kept turns fails the check. The helper can remove that thinking, or the request can send `"drop_block"`, which relies on `thinking.block_binding` and the `thinking-binding-controls-2026-08-01` beta header getting through.

*Newer:* Does the model lose those turns?

*Senior:* No. Claude Sonnet 5.5, like the other models with preserved thinking, still reads a kept turn without its thinking.